"Give AI the context and goals it needs" is the second section of AI Fluency for Scientists (beta) on Claude Academy. It explains that AIs tend to give generic answers unless they have context about the work, and it shows what an AI needs to know and how to make that context persist between sessions. Learners finish with an AI that already knows their research, methods and goals, plus five experiments to try with it.